**How to put a per-run spending cap on a Managed Agents deployment**

A deployment in Claude Managed Agents starts sessions, and it can give each of them a session budget, a hard ceiling on spend at public list rates. The feature is in beta and needs the `managed-agents-2026-04-01` beta header.

*Step 1: supply the budget.* Include the same `budget` object that a session takes, either when creating the deployment or when updating it:

```json
{
  "budget": {
    "type": "limit",
    "max_list_cost": { "amount": "2000", "currency": "USD" }
  }
}
```

The amount is counted in US cents, so `"2000"` is $20.

*Step 2: read the cap as per run.* The platform copies the cap onto every session that the deployment starts. With the value above, each run gets its own $20 ceiling. The deployment's cumulative spend across runs is not what the figure limits.

*Step 3: change it when needed.* An updated budget reaches only the sessions started after the change. Sessions already running keep the cap that was copied onto them.

*Step 4: clear it or restore it.* Send `"budget": null` to remove the deployment's cap. The equivalents in several SDKs and the CLI are:

| Client | Form |
| --- | --- |
| Python | `budget=None` |
| TypeScript | `budget: null` |
| Ruby | `budget: nil` |
| Java | `.budget(Optional.empty())` |
| C# | `Budget = null` |
| CLI | `--budget null` |

You can set a deployment budget again later. An individual session behaves differently: once its budget is removed, it cannot receive a new one.